A developer runs a support chatbot for a furniture retailer on the Claude API. Each request opens with the same long block of product manuals and return policies, and customers watch a blank bubble before the first word appears. The wait they notice is time to first token (TTFT), the delay between sending a request and receiving the start of the reply.

Prompt caching fits this symptom. The manuals and policies form a prefix, the unchanging opening part of the prompt. When a request reads that prefix from the cache, the model skips reprocessing it, so TTFT drops on every call that gets a cache read. Caching is set with `cache_control` markers on the request. The developer should cache the manuals and policies, time TTFT with and without caching, and check the usage data to confirm that reads are happening.